Versioning, lifecycle rules, encryption, the public access block, the bucket policy, tags and Intelligent-Tiering are among the settings Anthropic can read when it checks an Enterprise Frontier Safeguards (EFS) customer-held S3 bucket on Claude Platform. The matching actions are `s3:GetBucketVersioning`, `s3:GetLifecycleConfiguration`, `s3:GetEncryptionConfiguration`, `s3:GetBucketPublicAccessBlock`, `s3:GetBucketPolicy`, `s3:GetBucketTagging` and `s3:GetIntelligentTieringConfiguration`. Listing is also allowed for the prefixes `inventory/*` and `safeguards-data/inventory/*`. These grants belong to the verify role, the IAM role behind "Test setup" and later checks.